Reviewing a colleague's MCP client, Farid notices that one helper stamps the same metadata key on every message about a background job, from the first request to the last status check. SEP-1686 (Tasks), the Model Context Protocol proposal created 2025-10-20, uses two different `_meta` keys. The request that creates a task carries `modelcontextprotocol.io/task`:

```json
"_meta": {
  "modelcontextprotocol.io/task": {
    "taskId": "786512e2-9e0d-44bd-8f29-789f320fe840"
  }
}
```

The example `tasks/get` and `tasks/result` messages, both requests and responses, refer to the existing task through `modelcontextprotocol.io/related-task`:

```json
"_meta": {
  "modelcontextprotocol.io/related-task": {
    "taskId": "786512e2-9e0d-44bd-8f29-789f320fe840"
  }
}
```

Farid asks for the helper to be split: one key for starting a task, the other for follow-ups. These names belong to the proposal's record of the experimental `2025-11-25` feature, which leaves out later protocol changes.